Tomás runs a small real-estate agency and is coding remote home tours himself. He needs to set the video library up, get a buyer into the call, react to what happens during it and exit afterward.

All of this belongs to `VideoClient`, the root singleton of the Zoom Video SDK for Web. The "Singleton Hierarchy: Navigation Guide" in the Zoom plugin for Claude groups these methods as the session lifecycle. `init(language, assets, options)`, `join(topic, token, name, pass)` and `leave(end?)` each return `ExecutedResult`, and the `end` argument is optional. For events, `on(event, callback)` subscribes a handler and `off(event, callback)` unsubscribes it; both return `void`.

```js
const client = ZoomVideo.createClient();
client.init(language, assets, options);
client.on(event, callback);
client.join(topic, token, name, pass);

// when the tour is over
client.off(event, callback);
client.leave();
```